**Testing policy exceptions and partly covered follow-ups**

A support bot that answers from company policies should cope with exceptions and with questions its documents do not fully answer. One synthetic test message can be planned to probe both: a return request for a product that has a policy exception, followed by a related question that is covered only in part. That was the design Claude chose for the QUESTION variable, the template placeholder holding the customer's message, in the example output of "Generate synthetic test data for your prompt template," a Claude Cookbook recipe from August 2024 (Python, `claude-sonnet-5-5`).